**Anthropic's record of a sender versus the prompt's author**

If your Safety Case investigation needs the name of whoever typed a flagged prompt, look in the logs your organization keeps. What Anthropic offers through the Safety Cases API, a beta part of the Compliance API, is narrower: a single recorded sender per message at most, and sometimes none, shown as `null`. That recorded sender appears in the message read's `actor` field.